Copying a sample validator unchanged into a Claude API bash tool integration can block commands you expected to work. Creating a file with `cat > fetch_joke.py`, for instance, uses a spaced redirection operator, and spaced pipes and `&&` meet the same rejection, even though Anthropic's own bash tool examples use them. The set of permitted commands and operators is a choice for your application to make, not something settled by the Python `validate_command` example.